**Decision guide: display hints for an MCP client**

A client that implements the Model Context Protocol (MCP) schema version 2026-07-28 meets two types that guide presentation. `Annotations` informs how an object is used or displayed, and `Icon` describes an optionally-sized image for a user interface through a required `src` and the optional `mimeType`, `sizes` and `theme`. The questions below show which field answers which need.

**Who is this data for?** Read `audience` in `Annotations`. It is a list of `Role` values, so compare by membership and not by equality: `["user", "assistant"]` marks content that is useful to both.

**Can the data be left out?** Read `priority`, a number that rates importance for operating the server. At 1, the most important level, the data is effectively required. At 0, the least important level, it is entirely optional. Higher means more important, so 0 is not a first rank.

**Does the icon fit the slot?** Read `sizes`, an array of strings. An entry in WxH format such as `"48x48"` or `"96x96"` names a size at which the icon can be used, and `"any"` is the entry for scalable formats like SVG. When the array is not provided, assume the icon can be used at any size.

**Does the icon suit the background?** Read `theme`. An icon marked `"light"` was designed for a light background, and one marked `"dark"` for a dark background. When the field is not provided, assume the icon can be used with any theme.

An `Icon` with nothing but `src` therefore qualifies for every size and both themes.